Pressure testing Anthropic's latest Claude models against ambitious use cases was one activity Anthropic attributed to an investment firm in its article dated August 6, 2026. The firm, Millennium, carries out this testing in-house, and Anthropic describes it as part of continuing to push the frontier. The venue for the work is Millennium's internal AI lab.